**Q: We have no connectors set up, only a pile of exports. Can we still use root-cause-capa, and where does it get its data?**

You can. The root-cause-capa skill in Claude for Manufacturing requires no connector and runs on exports alone. Its inputs come from several places. It reads the plugin's consolidated dataset, plus historian (sensor history) and inspection exports from Microsoft 365. Lots, material receipts, supplier and purchase order come from the ERP, either Oracle NetSuite or Infor M3. Maintenance history comes from the CMMS, the maintenance management system, by way of the `data-consolidate` skill. That history is connector-sourced when a CMMS connector is live and export-sourced otherwise. The nonconformance report (NCR) under investigation comes from the `ncr-writeup` skill.